**Did Circleback go with Claude because it was the most efficient option?**

No, efficiency was not the deciding factor. Anthropic's case study on Circleback, the meeting intelligence platform, says the key differentiator for Claude was quality over efficiency. The company tested multiple AI models and open-source alternatives before making its choice. Co-founder Kevin Jacyna put the quality point in terms of prose: "Claude's writing feels more human and is nicer to read." That judgment is Jacyna's own. The Claude models Circleback had integrated throughout its platform at the time of the case study were Claude Haiku 3.5 and Claude Sonnet 4.